# Decision guide: tightening or loosening a Claude Code session

Several Claude Code CLI flags change what Claude may do in a session. Pick by the result you want.

| Goal | Flag |
| :- | :- |
| Take one tool away entirely | `--disallowedTools "Edit"` |
| Take away all MCP tools | `--disallowedTools "mcp__*"` |
| Take away every tool | `--disallowedTools "*"` |
| Keep a tool but block certain calls | `--disallowedTools "Bash(rm *)"` |
| Turn off skills and commands | `--disable-slash-commands` |
| Start in auto mode | `--permission-mode auto` |
| Skip permission prompts | `--dangerously-skip-permissions` |

**Deny rules.** `--disallowedTools`, also spelled `--disallowed-tools`, applies to a session that runs on the machine where you start it. A bare name removes the matching tools from Claude's context. A scoped rule leaves the tool in place and denies only calls that match the rule as written. `EndConversation` is an exception to removal, because it stays as long as any other tool remains.

**Skills and commands.** `--disable-slash-commands` covers both kinds and disables all of them for the session.

**Auto mode.** Do not reach for `--enable-auto-mode`, which was removed in v2.1.111. Auto mode now appears by default in the cycle of permission modes that `Shift+Tab` steps through, and `claude --permission-mode auto` begins a session in it.

**Bypassing prompts.** `--dangerously-skip-permissions` is equivalent to `--permission-mode bypassPermissions`. When a session is started in the background with `--bg`, this mode persists if the supervisor restarts that session.